**Q: I've been writing Automation Anywhere bots for years. I assume that if I ask the Automation Anywhere Code plugin for something small, it just hands me a standalone TaskBot with no Process around it. Correct?**

A: No. The plugin's listing in the Claude marketplace says: "Every solution is built inside a Process so it can grow." The statement covers every solution and makes no exception for small ones. A Process here is the Automation Anywhere structure of forms, approvals, decisions and AI agent steps that calls API Tasks and TaskBots. TaskBots are still part of what the plugin builds, and the Process calls them. The reason the listing gives for this design is room for growth.